**Q: A colleague told me `/eval-builder` only tests `/code-review`. We wrote a custom classifier for Claude Approvals, so do we need some other tool?**

No, your colleague's picture is incomplete. In addition to testing `/code-review`, the `/eval-builder` command in Claude Code (public beta, v2.1.346 or later, Claude subscription) can test a custom classifier for Claude Approvals. At the Claude Code prompt in your terminal, type `/eval-builder classifier` and then the classifier's name. For a classifier called `change_risk`:

```text
/eval-builder classifier change_risk
```

The classifier's `outputs` key has to use `criteria` or `ordinal` types. Claude helps you choose past pull requests, you state the answer that the classifier should give for each, and the eval reports how many answers were right.